**`send_message` failed on my Ruby message thread. Do I just send the same message again?**

Check `thread.messages` first. On a message thread (beta) in the Anthropic Ruby SDK, a failed `send_message` or `stream` may or may not have left your message in the thread, and the length of `thread.messages` tells you which.

If it is longer than it was before the call, the thread kept the message. Retry with no messages, since sending it again would repeat it:

```ruby
thread.send_message
```

If it has not grown, make the same call again with the same message. Recording the length of `thread.messages` before each call gives you the number to compare against.